**Loosening the Claude Code sandbox through delivered settings**

Tightening the sandbox without giving its proxy a credential needs no consent, which is why a `sandbox.credentials` block limited to `"preset": "standard"` or `deny` rules bypasses Claude Code's security approval dialog. Weakening isolation, or letting the proxy authenticate, reroute or read traffic, does need consent in sessions where Claude Code asks about server-managed settings. That covers other `sandbox.credentials` blocks, the `sandbox.network` keys `tlsTerminate`, `httpProxyPort`, `socksProxyPort`, `allowAllUnixSockets`, `allowUnixSockets` and `allowMachLookup`, plus `sandbox.filesystem.disabled`, `sandbox.allowAppleEvents`, `sandbox.allowNestedUserNamespaces`, `sandbox.allowNewRepositories`, `sandbox.enableWeakerNestedSandbox` and `sandbox.enableWeakerNetworkIsolation`.